New to a team that builds a car-wash loyalty app, a developer finds a blank in the configuration template where an identifier for the team's Claude environment should go. The teammate who set up the AWS side is on holiday.

The missing value is the workspace ID for Claude Platform on AWS. A workspace is created from the AWS Console once account setup is complete, and each workspace is bound to a single AWS region. The ID has the format `wrkspc_` followed by an alphanumeric identifier.

It can be looked up in either of two places. One is the Claude Console, under **Workspaces**. The other is the **Workspaces** section of the Claude Platform on AWS service page in the AWS Console. Because of the region binding, the developer should record the workspace's AWS region together with its ID and configure the loyalty app with that pair.